**My retry after a Claude refusal didn't get the fallback credit, and the outcome has a reason. Which reasons can I fix by changing what I send?**

With fallback credit (beta), `usage.fallback_credit` reports a `reason`, and these three are fixed by editing the request body within the token's 5 minutes:

- `body_mismatch`: a field, a message, or a beta differs from the refused request. Put it back as it was, or leave out the assistant message that you added.
- `variant_fields_present`: the fallback model doesn't accept some of your settings. Delete the fields named in `remove_to_redeem`.
- `continuation_only`: server tools ran, and your retry didn't continue the response. Add the `content` from the refused response.

The 5 minutes run from the refusal, so resend promptly.